**Cleaning up after a Claude Managed Agents run with MongoDB Atlas**

When a fraud-review run finishes, three things remain to be tidied: the session, the environment and the open database connection. The Claude Cookbook MongoDB Atlas example for Claude Managed Agents handles them in that order in Python and leaves the agent alone, since agents can be reused. Two calls under the SDK's `client.beta` namespace do the archiving, `sessions.archive` and `environments.archive`, and `mongo.close()` ends the connection:

```python
client.beta.sessions.archive(session.id)
client.beta.environments.archive(environment.id)
# Agents are reusable across runs; archiving is optional and permanent.
mongo.close()
print("archived session + environment; closed MongoDB connection")
```